Locating, browsing and reading documents from Claude draws on tools named `read_file`, `file_info`, `download_file`, `get_download_url`, `search`, `recent_files`, `browse_folder`, `list_roots`, `get_path` and `resolve_path` when the documents are stored in Voltn. These ten are among the tools that the Claude marketplace shows for the Voltn connector, which links Claude to that European file sharing and collaboration platform.